**Planning an agent that uses many MCP servers**

A design that calls for 25 Model Context Protocol (MCP) servers on a single agent goes beyond what Claude Managed Agents (beta) allows, because the ceiling is 20 per agent. A design with 20 fits, provided that each server has a name that no other entry uses. Both rules apply to the `mcp_servers` array supplied at agent creation.